A freelance developer writes a wish list for his Claude Code plugin. He wants to check an action before it happens, respond after an edit, keep the agent from quitting with work half done, and have project background ready at the start. He needs to know which moment each wish belongs to.

The plugin-dev hook-development skill pairs each capability with a hook event, the occasion on which a hook script runs. PreToolUse validates tool calls before execution, which covers his first wish. PostToolUse reacts to tool results, which covers the second. Stop and SubagentStop enforce completion standards, Stop for the main agent and SubagentStop for subagents. SessionStart loads project context. He places each hook under the matching event name in his plugin's `hooks/hooks.json`.